A firmware architect wants to combine two libraries in one product. Each looks acceptable on its own, but she suspects their terms may clash when put together. The `/oss-review` skill in Anthropic's claude-for-legal ip-legal plugin treats incompatible combinations as one of the failure modes it flags at the top of its memo.

According to the skill, GPL-2.0-only combined with Apache-2.0 is historically a known incompatibility. GPL-2.0 is a strong copyleft license and Apache-2.0 is a permissive one, so a permissive label on one side does not settle the question. The skill also says that combinations of MPL, EPL and GPL need careful checking; MPL and EPL are weak copyleft licenses with file-level or library-level disclosure. If her pair matches either pattern, it is listed under the memo's top-of-memo flags for a lawyer to review and decide.